When a salon cancels its subscription to an appointment-reminder writer, the back end disconnects the salon's Claude billing through the API and says nothing, counting on Anthropic's notice. One owner later complains that nobody told her.

Ending a connection through the API is one of the cases that sends email in Linked billing, Claude Platform's beta feature for billing an app's requests to a customer's Claude organization. Anthropic doesn't guarantee that the email is sent or delivered, though, and some organizations get no emails at all.

The product should tell the customer itself whenever it unlinks them, for example on the cancellation screen and in its own message. The same applies at sign-up: after **Link and authorize**, the browser returns to the app with no confirmation screen, and the app shouldn't rely on email to tell the salon that it's linked.